**If I leave a gateway alias unmapped, so it has no Effort control, what level do its sessions run at?**

For an unrecognized ID without `behavesAs` (the field that names the Claude model behind it), Claude Desktop on third-party (3P) works as follows on providers other than Amazon Bedrock and Google Cloud's Agent Platform, and on every provider in version 20.24353.0 or later:

- Conversations and sessions never run above the `maxEffort` cap on the alias's `inferenceModels` entry.
- When the alias is the default model, new ones start at `defaultModelEffort`, up to that cap.
- With only `maxEffort` set, they start at the cap or, in 20.24353.0 or later, at High if the cap is higher.

Users can't change the level themselves until you set `behavesAs`.